**I already pay for Scriptivox on their website. If I connect the plugin to Claude, do my existing minutes carry over?**

Yes, provided you pick your plan when you connect. The Scriptivox transcription plugin for Claude uses your own Scriptivox account, and at connection time you choose between two sources of usage. One is your Scriptivox plan, which has the same minutes and limits as the website. The other is your API credits. During the same connection step you also set how much Claude may do, so both the source of usage and the extent of Claude's access are your decisions.